A sales rep at a small software reseller is sure a certain prospect is in the system, yet a search of the contact list turns up nothing. The likely explanation is that the person exists in Salesforce as an unconverted `Lead` rather than as a `Contact`.

The `crm-autopilot` skill in Anthropic's small-business plugin allows for this by searching both objects by email. On the Lead side it adds the condition `IsConverted = false`. The filter is needed because converting a lead does not remove its row. Without the condition, someone who was once a lead and has since become a Contact would match twice: the old Lead row would appear beside the Contact it turned into.